Granting web access to an agent in Claude Managed Agents involves edits at two levels. At the environment level, the sites that `web_search` or `web_fetch` should use are added to `allowed_hosts`, the host list of `limited` networking, with the consequence that the sandbox can reach them as well. At the tool level, the same sites are listed in `allowed_domains`, or unwanted ones are excluded with `blocked_domains`. Both domain lists are set in the agent toolset, on the tool's `configs` entry.